**Reference card: `tool_choice` settings by Claude model**

The Claude API's `tool_choice` parameter decides when Claude uses the tools supplied with a request. Two of its four values, `any` and `tool`, are called forced tool use, and support for them varies by model rather than across the API as a whole.

- **Group A, accepts forced tool use:** Claude Fable 5 and Claude Opus 5.
- **Group B, rejects it:** Claude Fable 5.1, Claude Fable 5.2, Claude Mythos 5.1, Claude Mythos 5.2, Claude Opus 5.5, Claude Opus 5.6, Claude Sonnet 5.5 and Claude Sonnet 5.6.

| Setting | Meaning | Group A | Group B |
| --- | --- | --- | --- |
| `{"type": "auto"}` (default) | Claude chooses whether to use tools | Works | Works |
| `{"type": "none"}` | Tools are off limits to Claude | Works | Works |
| `{"type": "any"}` | At least one tool must be used | Works | 400 |
| `{"type": "tool", "name": "..."}` | The named tool must be used | Works | 400 |

**Combinations with `"disable_parallel_tool_use": true`.** Alongside `auto`, the flag limits a response to at most one tool call in both groups. Alongside `any` or `tool`, it yields exactly one call, and Group B has no such option.

**Combinations with `strict: true`.** This setting belongs on the tool definition. Under `auto`, it keeps the tool's arguments schema-valid when `stop_reason` is `tool_use`, which makes it the way to retain valid arguments in Group B. Using it together with `any` applies only to models that support forced tool use.

**Reading the card during an upgrade.** A request that moves from Claude Fable 5 to Claude Fable 5.1 crosses from Group A to Group B. Its `auto` and `none` settings carry over unchanged, while its `any` and `tool` settings need replacing.